**The Co Editors tag of the Zoom Events API**

Co Editors is a two-operation tag in the Zoom Events API, as recorded in the Events reference of the partner-built Zoom plugin in Anthropic's `knowledge-work-plugins` repository. Both operations use the same path:

```
GET   /zoom_events/events/{eventId}/coeditors  getCoEditors
PATCH /zoom_events/events/{eventId}/coeditors  coeditoractions
```

`getCoEditors` lists an event's co-editors. `coeditoractions` is summarized as "Add or remove event co-editors", so one PATCH operation covers both kinds of change.